Sending someone's contact card by email, to a single recipient or to several, involves a check in the Bondery plugin for Claude: the fields are previewed first, and the plugin waits until the user confirms who receives the card and which fields it carries. The skill responsible is share-person, one of the two Bondery skills that need Full access.